In a brewery's planning meeting, the developer of an internal batch-scheduling assistant assumes that staff at Anthropic will examine anything that gets flagged, so nobody in-house needs time set aside for it.

That assumption fails once the workspace uses Enterprise Frontier Safeguards (EFS), a beta offering on Claude Platform. Under EFS, Anthropic Human Review is always off. The admin doesn't have to disable it separately: saving the EFS selection makes the Claude Console turn Anthropic Human Review off for that workspace.

The reviewing moves to the brewery. Anthropic sends Safety Cases, the cases that the organization must review, and responsibility for them sits with the organization. The brewery should decide which people on its team do this work. The Verification Portal can also ask a company to confirm that it will respond to Anthropic's alerts within 48 hours and report back within 7 days.